**Q: One of my Claude tool parameters should only accept a few specific values. I assumed the only option was listing them in the description text. Is there something more structured?**

Yes, a JSON Schema `enum`, which lists the fixed set of values for that parameter. The Python tool library in the Claude Cookbook recipe "Tool search with embeddings" uses one for the `frequency` parameter of its `calculate_compound_interest` tool. This entry sits under `properties` in the tool's `input_schema`:

```python
"frequency": {
    "type": "string",
    "enum": ["daily", "monthly", "quarterly", "annually"],
    "description": "Compounding frequency",
},
```

The description stays short because the `enum` carries the four choices. `frequency` is also optional in that tool, whose `required` list is `["principal", "rate", "years"]`. The recipe's `get_weather` tool follows the same pattern, giving its `unit` parameter the enum `["celsius", "fahrenheit"]`.